Model calls sent from a customer's own server to a Microsoft Foundry resource can get the same zero data retention treatment as any other call to Claude on Foundry. The condition is that Anthropic has enabled legacy zero data retention (Legacy ZDR) on the Azure subscription in which that resource sits. This is how Legacy ZDR applies to self-hosted Claude Managed Agents.